**"Buttons not clickable" in a Zoom chatbot message**

"Buttons not clickable" is caused by a missing `value` field, according to the Team Chat troubleshooting guide of the Zoom plugin for Claude in Anthropic's knowledge-work-plugins repository. Buttons are defined as items inside a block with `"type": "actions"`, and each item needs both `text` and `value`. An item written as `{ "text": "Click Me" }` is incorrect. The corrected block looks like this:

```javascript
{
  "type": "actions",
  "items": [
    { "text": "Click Me", "value": "clicked" }
  ]
}
```